Reaching the spending cap of a Claude Managed Agents (beta) session, its session budget, pauses the session's dynamic workflow runs. The platform calls the paused state `idle` and reports it with `workflow_run.status_idle`. A client reading that event gets the `workflow_run_id` but no explanation, so it cannot tell a budget pause from another kind by the payload. The absence of the event proves little as well, since a run paused after an interrupt might never emit it.